Selecting models, coordinating generation and iterating on results are three jobs that a user can hand to an agent after describing creative goals in natural language. fal, a generative media platform listed in the Claude Marketplace, says that its Claude-powered creative agent takes on all three. The agent that does this work is called fal Agent.